Checking what your Rust code sends to the Claude API, such as the `max_tokens` value, is possible with a mock client that records requests and returns responses you queued. Anthropic's beta Rust SDK provides one, `anthropic::transport::mock::MockHttpClient`:

```rust
let api = MockHttpClient::new();
api.push_message(Message::mock("OK"));

let params = MessageCreateParams::builder()
    .model(Model::ClaudeOpus5_6)
    .max_tokens(512)
    .messages([MessageParam::user("Ping")])
    .build();
api.client().messages().create(params).await?;
assert_eq!(api.last_request().json()["max_tokens"], 512);
```

The mock belongs to an optional Cargo feature of the `anthropic` crate named `test-util`, which `cargo add anthropic --features test-util` turns on.